An identifier that begins with `slch_` names a channel object for Claude Tag, while Slack has its own identifiers for the same channel, such as `C0456EFGH` for the channel and `T0123ABCD` for its workspace. Anthropic's Terraform provider (public beta) keeps the two kinds apart. Slack's values are read from the read-only `slack` attribute, and the `slch_` value is the `id` of the `anthropic_beta_claude_tag_slack_channel` data source.

```hcl
output "slack_channel_id" {
  value = data.anthropic_beta_claude_tag_slack_channel.example.slack.channel_id
}
```